# Porting guide: from a shell script to Go for Claude on Amazon Bedrock

A prototype often starts as a cURL call to InvokeModel, the API on Amazon Bedrock's `bedrock-runtime` endpoint. This one calls Claude Opus 5.6:

```bash
curl https://bedrock-runtime.us-west-2.amazonaws.com/model/global.anthropic.claude-opus-5-6/invoke \
  --aws-sigv4 "aws:amz:us-west-2:bedrock" \
  -u "$AWS_ACCESS_KEY_ID:$AWS_SECRET_ACCESS_KEY" \
  -H "x-amz-security-token: $AWS_SESSION_TOKEN" \
  -H "content-type: application/json" \
  -d '{
    "anthropic_version": "bedrock-2023-05-31",
    "max_tokens": 1024,
    "messages": [{"role": "user", "content": "Hello, world"}]
  }'
```

The Go counterpart below uses Anthropic's Go SDK and its `bedrock` subpackage, and it targets Claude Opus 4.6:

```go
package main

import (
	"context"

	"github.com/anthropics/anthropic-sdk-go"
	"github.com/anthropics/anthropic-sdk-go/bedrock"
)

func main() {
	client := anthropic.NewClient(
		bedrock.WithLoadDefaultConfig(context.Background()),
	)

	_, err := client.Messages.New(context.Background(), anthropic.MessageNewParams{
		Model:     "global.anthropic.claude-opus-4-6-v1",
		MaxTokens: 256,
		Messages: []anthropic.MessageParam{
			anthropic.NewUserMessage(anthropic.NewTextBlock("Hello, world")),
		},
	})
	if err != nil {
		panic(err)
	}
}
```

**Credentials.** The script passes the access key, secret key and session token itself and signs with `--aws-sigv4`. In Go, `bedrock.WithLoadDefaultConfig` uses the default AWS credential provider chain.

**Model ID.** It moves from the URL path to the `Model` field. Both IDs are a base model ID with `global.` in front, which selects global cross-region inference. Every other prefix denotes a regional endpoint named for a geography, such as `jp` for Japan or `au` for Australia, and the endpoint types available vary by model.

**Region.** The `us-west-2` in the cURL host does not make the call regional. A global request can still name an AWS region, because the routing choice lives in the prefix.

**API version.** The script sets `anthropic_version` in the body. The latest Anthropic SDK sends `2026-10-21` by default, which models numbered 4.6 or lower don't support on Bedrock, and such requests can return a 400 error. For Claude Opus 4.6, pin the Go SDK to its last major version before `2026-10-21`.